At a small online bookshop, every pull request waits for two reviewers, even when it only rewords an internal comment. Devon, who maintains the storefront, would like harmless changes to need one person while riskier ones keep needing two.

A classifier in Claude Approvals makes that distinction possible. Claude Approvals, in public beta for organizations on Team and Enterprise plans, sets who has to approve a pull request through rules in `.claude/approvals.yml`. A classifier has three parts: a name, a question, and the answers it can give. The question is about the change, for instance how risky it is or whether Code Review passed, and a rule can depend on the answer.

Devon can therefore have a rule require two approvers, or only one when a risk classifier rates the change as low. With a custom classifier named `change_risk`, the condition for that case reads:

```yaml
if: "repo/change_risk = low"
```